Over several weeks, Olivia planned a community theatre production in a single Claude chat: casting, budget, rehearsal calendar. Afraid the conversation would grow too long to continue, she kept pasting her own recap into a separate file.

On a paid Claude plan with code execution enabled, Claude handles this itself. As a conversation approaches its context limits, Claude automatically summarizes earlier messages. Because of that, most such users rarely meet length limit errors in normal use.

Summarization doesn't discard the past. The full chat history is preserved, so Claude can reference it even afterward, and Olivia can still ask about the casting decisions from week one. She should confirm both conditions, a paid plan and code execution turned on. The error remains possible in rare cases, such as a very large first message.